No sub-feature of Claude Managed Agents (beta) is HIPAA eligible, so picking a different part of the product doesn't change the status. Because its long-running sessions keep their history, sandbox state and outputs on the server, Anthropic's managed agent harness currently falls outside HIPAA Business Associate Agreement coverage, usually shortened to BAA coverage.